**Serial numbers smeared by three rounds of shrinking**

Elevator technicians photograph motor nameplates, and a maintenance service asks Claude Sonnet 5.6 (`claude-sonnet-5-6`) to read the serial numbers. To save mobile data, the phone app saves a small JPEG, the upload server re-encodes it, and the backend encodes it once more. Digits now come back wrong.

Lossy compression has a real benefit with the Claude API: JPEG or lossy-mode WebP makes the request smaller, which can lower latency. The cost is artifacts that can degrade how well the model performs, and repeated compression passes make that risk greater. Heavily compressed JPEG text can become difficult to read.

The team drops the extra passes and keeps a single one. To check the quality setting, they save the exact file that leaves the backend in the Messages API request and open it, since the technician's original photo does not show what the model received.